# Support thread: the same code works on turn one and fails on turn two

**Developer:** Our Claude API account was opened in September 2026. The first call to `claude-fable-5-1` succeeds and the second returns a 400 error. Between calls we rewrite `system` to insert the number of steps remaining, and we send back the thinking blocks from the first response.

**Engineer:** The rewrite causes it. Since September 1, 2026, the API has checked on Claude Fable 5.1 that nothing before a replayed thinking block has changed. A change to `system`, `tools`, or an earlier message returns a 400 error for accounts that are new on or after August 31, 2026, which includes yours. On Amazon Bedrock and Claude Models on Google Cloud (Google managed), the date goes by first use of any Claude model there.

**Developer:** We still need the step count on every turn.

**Engineer:** Leave `system` alone and use a turn-scoped system message, released in beta the same day. Send the `mid-conversation-system-clear-at-2026-08-21` header and add a mid-conversation `role: "system"` message with `clear_at: "next_user_message"`. It renders for that turn only, then stays in the history at no token cost. Such reminders don't pile up, and they invalidate neither later thinking blocks nor the prompt cache.

**Developer:** What if some edit can't be avoided?

**Engineer:** The `thinking-binding-controls-2026-08-01` beta header lets you set `prefix_mismatch_behavior`, which decides whether blocks that fail the check are rejected or dropped. That header also reports dropped blocks in the `input_transformations` response field. Expect entries there if you ever replay Claude Fable 5.1 or Claude Mythos 5.1 blocks to an earlier model, because they are kept only for the same model or a newer one.